**Q: Budgeting question: for an automated config search I just pay for the eval runs, correct?**

There are two bills. Anthropic's first tau2-bench retail search with the Claude API skill's `hillclimb` command, run September 6, 2026, spent $179 USD on evaluation runs and $228 USD on the search's own tokens, the larger share. The return was a move from Claude Opus 5 at default effort to Claude Sonnet 5 at `low` effort with one prompt edit. Counting the agent's tokens alone, cost went from $0.135 to $0.047 USD per task, or from about $1,350 to about $470 USD at 10,000 conversations a month. A return isn't guaranteed: Anthropic's second search, starting from Claude Sonnet 5, took about 19 evaluation runs and $120 USD and kept nothing.